A DevOps engineer logs command output with a `PostToolUse` hook, a hook that runs after Claude Code uses a tool. Lately the log is nearly empty for deployment checks such as `sleep 300 && ./check.sh`.

Claude Code 2.1.349 (December 16, 2026) explains it. The release changed commands with a long `sleep` to run instead of being blocked, on every provider. Such a command moves to the background at its timeout, or when you send a message. The release also changed `PostToolUse` hooks to get little or no output from a `sleep` command that moves to the background.

If her log must have that output, she can set:

```bash
export CLAUDE_CODE_DISABLE_BACKGROUND_TASKS=1
```

This avoids the missing output, but it turns off all background tasks, not only the ones involving `sleep`.